A startup founder is about to put a small server online so that she can reach her agents from claude.ai. She is in a hurry and is tempted to deploy first and decide later which agents the server should be able to touch.

The CLAUDE.md of the Managed Agents MCP server (TypeScript) quickstart, in anthropics/claude-quickstarts, sets the opposite order. For the HTTP path, the one used for a claude.ai custom connector, it says not to skip "What the token can reach" while walking through the setup, and to get `ALLOWED_AGENT_IDS` set before anything is deployed.

The quickstart's README describes the server as a remote control for every agent its credentials can reach. `ALLOWED_AGENT_IDS` is the setting behind the check that each tool's scope runs. The founder should set it first and deploy afterwards.